# Tutorial: bringing a Go service's Skills under version control

This walkthrough suits a service that uses the Go SDK to manage Skills on Claude Platform and wants their definitions kept in Git.

**Step 1: upgrade to Go SDK 1.68.0.** This version shipped on August 27, 2026, together with Python 1.2.0, TypeScript 0.122.0, Java 2.59.0, Ruby 1.67.0, and C# 12.44.0. In these releases, `client.beta.files` and `client.beta.skills` stopped sending the `files-api-2025-04-14` and `skills-2025-10-02` beta headers. Their responses now match the shapes of `client.files` and `client.skills`. Any request that still sends those headers keeps getting the beta shapes, so check whether your own code adds them.

**Step 2: rename one type.** The beta Messages type for the container Skill reference changed from `BetaSkill` to `BetaContainerSkill`.

**Step 3: review deletions.** After the upgrade, `client.beta.skills.delete()` removes a Skill along with every version of it. Confirm that each call site intends that result.

**Step 4: describe resources in files.** Version 1.30.0 of the `ant` CLI (September 3, 2026) added `ant apply`, which creates and updates skills, agents, environments, memory stores, and deployments from files in your repository. Write one description per resource.

**Step 5: apply and approve.**

```bash
ant apply
```

The command prints a plan. Read it, then approve it.

**Step 6: commit the lockfile.**

```bash
git add claude-lock.json
git commit -m "Add claude-lock.json"
```

`ant apply` writes `claude-lock.json`. With it committed, later runs on a laptop or in CI update the same resources instead of creating new ones.